**Q: Which EFS setup choices are one-way? I want sign-off from the right people before I touch them.**

Get sign-off on three in particular. During Enterprise Frontier Safeguards (EFS) setup in the Verification Portal, Anthropic's site for applying to programs, your company can't reverse these on its own:

- linking another of your organizations
- selecting **Customer use** when you answer how an organization is used
- accepting the terms

Anthropic gives these as examples of choices you can't undo yourself, so don't assume that every other choice is reversible. Settle which organizations to link and how each one is used before you click the setup button, and read what getting access changes before accepting. EFS is in beta and is available under your agreement with Anthropic.